**Design note: one builder for citation sources on the Claude API**

Our Python service sends documents to `client.messages.create` with citations enabled, so that answers point to supporting passages. The feature supports plain text, PDF, and custom content documents. They may be given directly in the message (text, base64, or URL) or by reference to a Files API upload. This note covers the `source` shapes for plain text and PDF.

```python
inline_text = {"type": "text", "media_type": "text/plain",
               "data": "Plain text content..."}

pdf_base64 = base64.standard_b64encode(
    pathlib.Path("/path/to/document.pdf").read_bytes()
).decode()
local_pdf = {"type": "base64", "media_type": "application/pdf",
             "data": pdf_base64}

hosted_pdf = {"type": "url", "url": pdf_url}

uploaded = {"type": "file", "file_id": file_id}

def document_block(source):
    return {
        "type": "document",
        "source": source,
        "title": "Document Title",
        "context": "Context about the document that will not be cited from",
        "citations": {"enabled": True},
    }
```

Strings already in memory go out as `inline_text`, with the `text/plain` media type. A PDF on local disk becomes `local_pdf`: its bytes are encoded to base64, decoded to a string, and labeled `application/pdf`. For a PDF hosted on the web, `hosted_pdf` carries only the type and the address, held here in `pdf_url`.

The `uploaded` shape is shared by plain text files and PDFs stored through the Files API. Its `file_id` comes from the `id` in the upload's return value.

Only `source` varies among the four cases, so `document_block` sets the citations flag in one place. Callers put the resulting block in a user message and follow it with a `text` block that holds the question.